**Scheduled tasks in Claude Code Desktop**

Scheduled tasks are a Claude Code Desktop feature that starts a new Claude session automatically, at a time and frequency the user picks. Each task holds instructions for Claude and a schedule for when to run them. The feature is built for work that recurs: daily code reviews, dependency audits, checks for dependency updates, and morning briefings that draw on the user's calendar and inbox.